Two backups sit in a language-tutoring startup's storage, one taken before release 0.20.0 of self-hosted Claude Managed Agents and one taken after the team moved to 0.20.0. A developer writing the restore runbook asks whether both need the step that halts timed jobs and multi-step runs.

Only the newer one does. A backup taken on 0.20.0 or later can hold work that restarts as soon as a server does, so the restore includes stopping schedules and workflows before any server starts. That means pausing scheduled deployments in the restored database and ending any dynamic workflow run that must not continue, using `cma-server sched` while no server is running.

A backup from an earlier release skips the step. The deciding factor is the release on which the backup was taken, so the runbook should check that first.